Results that arrive with no execution step in the developer's code are the mark of one class of tool in the Claude API. Anthropic runs these tools on its own infrastructure. The behavior holds unless Claude calls such a tool within the same group of parallel tool calls as a client tool, meaning a tool that the developer's application runs. Tools in this Anthropic-run class are server tools, and they include `code_execution`, `tool_search`, `web_fetch` and `web_search`.